**Letting an automated task reach Slack, Linear and other services**

Suppose support requests arrive in a Slack channel and you want them triaged into Linear issues automatically. A Claude Code cloud scheduled task (a research preview feature previously named routines) can do both halves in a run, reading from one service and writing to the other. Access to such external services comes from the claude.ai integrations connected to your account, which are known as MCP connectors.